The dd-meeting-prep skill, from the private-equity plugin in Anthropic's anthropics/financial-services repository, states in its description both when to use it and which requests trigger it. It is intended for use ahead of any diligence meeting or call. The relevant part of the description reads:

```
Use before any diligence meeting or call. Triggers on "prep for management meeting", "diligence call prep", "expert call questions", "customer reference questions", or "meeting prep for [company]".
```